An Owner of a children's hospital's Claude organization has a list of Slack channels cleared as free of protected health information (PHI). So far his plan has been to email staff asking them to use the assistant only there. Claude Tag, the Claude app that works in Slack channels, has settings for this on the Enterprise plan.

He works through five steps:

1. Turn Claude off everywhere by default.
2. Reset workspaces and channels that have their own setting.
3. Turn Claude on only in channels approved as PHI-free.
4. Turn off direct messages.
5. Block channel names that signal PHI.

Every one of these settings is at `claude.ai/admin-settings/claude-tag`. The workspace and channel settings are on the **Channels** tab under **Claude's access**. Legal and compliance teams should review the setup before Claude is turned on.